The generation agent template in the plugin-dev toolkit's `system-prompt-design.md` (Anthropic's `claude-plugins-official` repository) is meant for agents that create code, tests or documentation, and it ends with three edge cases. Each pairs a difficulty with a response: missing context, patterns that disagree with one another, and requirements that are complex.

```markdown
**Edge Cases:**
- Insufficient context: Ask user for clarification
- Conflicting patterns: Follow most recent/explicit pattern
- Complex requirements: Break into smaller pieces
```